`SubagentHandback` is a Claude Code tool that delivers a subagent's final report. A subagent is an agent spawned with its own context window to handle a task, and the report goes to whichever conversation receives that subagent's result. The classifier reviews the report before delivery. Claude Code provides the tool only in auto mode, to most subagents other than forks, and it requires Claude Code v2.1.271 or later.